**Combining `env` and the budget option to cap subagents (Claude Agent SDK)**

`CLAUDE_CODE_MAX_SUBAGENT_SPAWN_DEPTH`, `CLAUDE_CODE_MAX_CONCURRENT_SUBAGENTS`, and the budget option can be set together on one query. With the values below, subagents cannot use the Agent tool to spawn others, at most five run at a time, and the query stops once estimated spend reaches $5. Use Python SDK v0.2.127 or TypeScript SDK v0.3.219, or later.

```python
env={
    "CLAUDE_CODE_MAX_SUBAGENT_SPAWN_DEPTH": "1",
    "CLAUDE_CODE_MAX_CONCURRENT_SUBAGENTS": "5",
},
max_budget_usd=5.0,
```

```typescript
env: {
  ...process.env,
  CLAUDE_CODE_MAX_SUBAGENT_SPAWN_DEPTH: "1",
  CLAUDE_CODE_MAX_CONCURRENT_SUBAGENTS: "5",
},
maxBudgetUsd: 5,
```